**Panicking a little: my Managed Agents session says `"amount": "187"`. Did one run cost $187?**

No, it comes to $1.87. For Claude Managed Agents (beta), `usage.list_cost` expresses the amount as a whole number of cents, stored as a string and paired with a currency code:

```json
"list_cost": {
  "amount": "187",
  "currency": "USD"
}
```

The figure is the session's cumulative consumption priced at public list rates. In code, parse the string as an integer and divide by 100 to display dollars. A session budget's amount follows the same unit, so "500" there means $5.